Rafael is writing one Python function that builds Claude API request parameters for every configuration in his speed benchmark of a recipe assistant. He copied the same dictionary of reasoning options into all of them and wonders which fields belong to which configuration.

The Claude Cookbook's latency optimization notebook gives a pattern for the `thinking` parameter. It sends adaptive thinking, its baseline, as `thinking={"type": "adaptive", "display": "omitted"}`, and it adds the `display` field only when the type is adaptive:

```python
def thinking_param(kind):
    thinking = {"type": kind}
    if kind == "adaptive":
        thinking["display"] = "omitted"
    return thinking
```

The notebook's other two types, `"disabled"` (used with Claude Haiku 5.5) and `"between_tools"` (used with Claude Sonnet 5.5), go out with `type` alone. Rafael sets `request["thinking"] = thinking_param("adaptive")` for his baseline runs.